**Q: Is defining tools for Claude still a beta thing anywhere? And what do I need in place before trying it?**

Defining tools has stable status on all of these platforms:

- Claude API
- Amazon Bedrock
- Amazon Bedrock (bedrock-runtime)
- Claude Platform on AWS
- Claude Models on Google Cloud (Anthropic managed)
- Claude Models on Google Cloud (Google managed)
- Microsoft Foundry

The setup prerequisites are a Claude API key and a working SDK or cURL setup, and you should also be familiar with the basics of tool use. From there, a Messages API request takes your tool definitions in its top-level `tools` parameter.